**Q: We're on Claude Enterprise, the top-tier plan, so I assumed we'd have every voice feature. Why can't I ask Claude to build a slide deck by voice?**

Enterprise doesn't include that capability. Giving Claude tasks in voice mode, which means asking it to create or update documents, presentations, and spreadsheets while you continue talking, is offered on the Pro, Max, Ultra, and Team plans. Free and Enterprise plans don't have it, even though voice mode itself is available on all plans.

The device matters too. On an eligible plan, voice tasks work in Claude Mobile, Claude Desktop, on the web, and in CarPlay. Claude for Apple Watch doesn't support them.